**Q: I need Claude to pick one category from a fixed list. How do I restrict it, and can I then compare the result with a plain `==`?**

Add an `enum` list to the string field in your JSON schema and send the schema through structured outputs, using the `output_config` parameter of the Claude API request. The list gives the values that Claude can choose from:

```python
"trade": {
    "type": "string",
    "enum": ["plumbing", "electrical", "heating", "other"],
},
```

An exact, case-sensitive comparison is risky, though. Claude might change a value's capitalization, so an app calling Claude Opus 5 (`claude-opus-5`) should ignore capitalization when it reads the value. In Python, after parsing the reply into a dictionary named `ticket`, compare like this:

```python
is_plumbing = ticket["trade"].lower() == "plumbing"
```